**Which leftovers from a Claude Haiku 4.5 request get rejected outright by Claude Haiku 5.5?**

*I'm writing a lint rule for our Messages API payloads before we change the model ID. What should it flag as a hard failure?*

Have it flag four patterns, each of which returns a 400 error on Claude Haiku 5.5:

1. A budgeted thinking setting, `thinking: {"type": "enabled", "budget_tokens": N}`. Use `{"type": "adaptive"}` or omit the field.
2. A prefill, meaning a final assistant turn in `messages`. It fails even with thinking turned off, so end on a user turn.
3. The `computer_20250124` tool. Declare `computer_toolset_20260801` in its place.
4. The `fine-grained-tool-streaming-2025-05-14` beta header when the request also has a toolset entry. Set `eager_input_streaming: true` on each user-defined tool that needs fine-grained streaming.